Benchmarking marketing performance draws on two kinds of information: what a company knows internally and what external market data shows. Claude can check one against the other when several integrations, meaning tools connected to Claude, are available to it. That is the reason to connect multiple integrations for use with Research, Claude's feature for deep investigation across tools and online sources.